**Q: I flipped a credential's injection location in step 2 of the road trip planner README. Am I right that running setup again won't undo it?**

Yes, your flip survives. Once `ant apply` finishes, the setup script of Anthropic's road trip planner quickstart adds two `environment_variable` credentials to the vault. Each has an `injection_location`, the field that says where in the request the key is placed. The script hardcodes the location each vendor documents: header for the National Park Service and body for Windy. Those two credentials are created once and left alone afterward, so a later run of `./agents/setup.sh` does not reset a change made in README step 2, the vault demo.